A pharmacist at Epic served as Seth Hain's example of a non-developer applying tools like Claude Code. Hain, Epic's SVP of R&D and a friend of the pharmacist, told Anthropic that the pharmacist came back with a full prototype of new functionality he wanted in MyChart, Epic's software for patients. AI let him show the idea in an interactive way that went beyond slides or written documentation, and the prototype became a quick link that colleagues were exploring and iterating on together.